AWS Startups Solution Architecture, a plugin in the Claude marketplace from the AWS Startups Solution Architecture team, includes six skills. They are `agentcore-patterns`, `cost-regression-check`, `hcls-stack-check`, `multi-tenant-isolation`, `self-hosted-llm-batch-inference` and `self-hosted-llm-serving`. Each skill has its own short description on the listing, most of them stating the situation in which the skill should be used.